Wen leads a five-person growth team at a home insurance broker. Whenever someone asks for a performance review, they first have to retype the team's cost goals, its monthly limits and the way campaigns are labeled. Wen wants to record all of that once.

The Supermetrics Ads & Marketing Analytics plugin in the Claude marketplace includes the business-profile skill, which its listing says saves and reuses the team's marketing targets and context. The items it names are target CPA (cost per acquisition), ROAS (return on ad spend) and CPL (cost per lead), along with monthly budgets, business type, KPIs (key performance indicators), fiscal calendar, naming conventions, brand rules and "known context."

Wen's three recurring items all fit that list: cost goals as target CPA or CPL, limits as monthly budgets, and campaign labels as naming conventions.